**Three ways key setup goes wrong in a verdict server**

An undecodable secret, an empty key and the wrong base64 alphabet each break signature checking for Inference hooks, the Claude Enterprise feature in which an AI security server allows or denies requests. For the first two, reject the request; an empty key would let any sender forge a valid signature. The third comes from URL-safe decoding, which derives wrong bytes once `+` or `/` is in the secret, and that is the usual case. Use Python's standard decoder on the text that follows the `whsec_` prefix:

```python
key = base64.b64decode(secret.removeprefix("whsec_"), validate=True)
```